**Q: I keep losing the thread when a project stretches over several Claude Code sessions. Someone mentioned Baton. What is it?**

Baton is a plugin listed in the Claude marketplace, and its listing describes it as "Persistent memory for long-running work." The purpose is continuity: tasks, decisions and next steps survive from one Claude Code session to the next, so they are still available after the session that produced them has ended. Baton does this by giving each task a folder that contains a logbook. It ships with four local hooks, which run on Claude Code events and maintain that structure, and with five skills.